`include_inherited=true` widens the response of the workspace endpoint in Claude's Rate Limits API, part of the Admin API. Without it, the endpoint returns only overrides stored on the workspace, so `source.type` is `workspace` on every limit value. With it, values inherited from the organization appear as well. The `source` field separates the two kinds: `{"type": "workspace"}` marks an override, and `{"type": "organization"}` marks an inherited value.